**Q: I'm new to our Claude admin work and saw `claude_artifact_connector_share_created` in the compliance feed. What did the person actually do?**

That member turned on Live sharing for one of their connectors on an artifact. A connector here is an MCP server. The Compliance API writes this activity to the feed at `GET /v1/compliance/activities`.

With Live sharing on, the connector calls that the member approved run with that member's access when other people view the artifact. So a colleague who opens the artifact triggers calls under the sharer's access. This happens only as the organization's sharing settings allow. The results of those calls can be saved in the artifact.